**Sorting my backlog into good and bad candidates**

*Four jobs: ping 50 endpoints, condense a bulky sales export, run iterative document searches, and a form that asks the user after every call. Which suit tool calls from code?*

The first three suit programmatic tool calling, in which Claude's script in the code execution container calls your tools. Pinging 50 endpoints is a fan-out operation across many items, like looking up 20 records. The sales export is a large result that code can filter, aggregate or summarize before it reaches Claude's context. The document searches are agentic search and retrieval, dominated by repeated queries and result filtering. The form is a weak fit, because its tools need immediate user feedback between calls.